Upgrading the Claude dependency in a Java project that works through a cloud platform means editing two version numbers, not one. Such a project depends on the core `anthropic-java` library and also on a second artifact specific to the platform, and the Anthropic Java SDK calls for the same version on both. The second artifact is needed because the core library leaves platform integrations out. Anthropic calls these separately shipped packages add-ons, and an add-on is always installed alongside `anthropic-java`.